A nightly Python job at a bookstore chain writes shelf-card blurbs with Claude Opus 4.6 on Amazon Bedrock's `bedrock-runtime` endpoint. The developer wants Bedrock to send each request wherever capacity is free. A global endpoint does that, and selecting it takes only the `global.` prefix on the base model ID:

```python
from anthropic import AnthropicBedrock

client = AnthropicBedrock(aws_region="us-west-2")

message = client.messages.create(
    model="global.anthropic.claude-opus-4-6-v1",
    max_tokens=256,
    messages=[{"role": "user", "content": "Write a shelf card for a sea-voyage novel."}],
)
```

The SDK version needs care. The latest SDK sends API version `2026-10-21` by default, which models numbered 4.6 or lower don't support on Bedrock, so such requests can return a 400 error. For Claude Opus 4.6, install with `pip install -U "anthropic[bedrock]<2"` and pin the version so that a later install doesn't upgrade it.